**Format and preamble fixes in Anthropic's prompt engineering guide**

"Best practices for prompt engineering for 2026," an Anthropic guide dated November 10, 2025, names prefilling as a fix for two problems. When response format is inconsistent, it recommends adding examples to the prompt (few-shot) or using prefilling to control the start of the response. When the AI includes unnecessary preambles, it recommends prefilling or an explicit request: "Skip the preamble and get straight to the answer."